A freelance Japanese-to-English translator wonders whether AI drafts of comics are ever usable, especially when a page is full of written sound effects. She also wonders what work would be left for her.

Anthropic's case study of the manga startup Orange addresses both points. It reports that Orange maintains a 50-75% adoption rate of Claude-generated translations. It also says that with Claude, Orange successfully translates complex elements like onomatopoeia, the words that imitate sounds, along with specialized expressions. As for the human role, the study says the arrangement enables translators to focus on the creative and nuanced aspects of localization. These are Anthropic's reported results for Orange's manga work, and they describe a process in which translators remain involved.